A sales operations lead at a software company watches her reps build every proposal by hand. They research the prospect, find relevant customer stories, work out a price, and write it all up. She wants one agent to hand out those jobs and produce the finished document.

Claude Managed Agents, which is in beta, supports this with the multi-agent coordinator pattern. One agent, the coordinator, sequences several specialist subagents, each a separate agent with a narrow job, and then writes the final deliverable itself. The team is set up through the coordinator's `multiagent` config.

The Claude Cookbook recipe "Multiagent: coordinate a specialist team", published May 3, 2026, works through her kind of case in Python. Its coordinator runs a web-search researcher, a file-reading librarian and a rules-based pricer, and the coordinator writes the sales proposal.